**What happens when a wrapped MCP tool fails?**

*First time running a self-hosted sandbox worker for Claude Managed Agents. It forwards calls to an MCP server on our network. If the server says the tool call failed, does the agent ever hear about it?*

Yes. In Claude Managed Agents (beta), a wrapped MCP tool is invoked like any custom tool: the agent emits `agent.custom_tool_use`, the worker forwards an allowed call to the server, and the response goes back as `user.custom_tool_result`. When the server reports a tool error, the worker posts an error tool result, which the model can react to.

A call that hangs is a different case from a reported error. For that, set a timeout on the MCP client so the stall becomes an error result too.